**Is there a separate tool for work that happens inside a web page?**

*Chatty background: I've only used computer use on Claude Haiku 4.5, and everything my agent does is on websites. Someone mentioned a browser-specific option, but I don't know its name or which model has it.*

It's called the browser use tool, and its identifier is `browser_toolset_20260801`. It is meant for tasks inside webpages, which matches what your agent does.

Model support is the catch for your current setup. Claude Haiku 5.5 supports the browser use tool and Claude Haiku 4.5 doesn't, so adopting it means moving off Claude Haiku 4.5. On the Claude API, the Claude Haiku 5.5 model ID is `claude-haiku-5-5`. Keep it distinct from `computer_toolset_20260801`, which is the toolset for computer use on Claude Haiku 5.5.